**The `churn` block**

The `churn` block of an MCP Inspector load summary describes the sessions created by `--load-churn`, where workers repeatedly connect, call and disconnect. Its fields are `opened`, `failed`, `closeFailed`, `connectMs` (which includes the handshake) and the connect `errorMessages`. Connecting is normally left out of call latency. Open loop (`--load-open-loop`) is the exception: there each call is timed from its scheduled start, so the connect falls within the call's latency.